More than 10,000 APIs can be searched from within Claude through a single marketplace entry. Its tagline reads "Search 10,000+ APIs and get the one you need." That entry is Jentic, whose page in the Claude marketplace sits at claude.com/marketplace/plugins/jentic and is aimed at people who need to find an API for something they are building.